**Q: Can you give me the click path for setting up an environment for Claude in Slack?**

Claude Tag environments take two admin pages, and both steps need an Owner.

1. On the **Cloud environments** page in admin settings, add an organization-shared environment. Fill in its setup script, environment variables, and network access level.
2. Go to **Claude's access > Channels** and open the page for the scope you want. A scope is a channel, a workspace, or the whole organization, which is the **Slack** page.
3. On that page's **Advanced** tab, pick your environment in **Environment** under **Sessions**.

Then start a fresh Slack thread to test it, because threads already underway keep the environment they started on.